**In the Claude Messages API, can I let web fetch follow links from web search results but not links found in pages it already fetched?**

Yes. Set `server_tool_results` inside the web fetch tool's `url_sources` object. That field picks which server tools' results contribute fetchable URLs, and it takes one of four forms: `all`, `none`, an `only` list or an `except` list. The lists name server tools from your request's `tools` array, each as a `tool_reference`. Among server tools, only `web_search` and `web_fetch` results ever contribute URLs, so naming any other server tool in an `only` list adds nothing. For your case, list `web_search` alone:

```json
{
  "type": "web_fetch_20260318",
  "name": "web_fetch",
  "url_sources": {
    "server_tool_results": {
      "type": "only",
      "tools": [{"type": "tool_reference", "name": "web_search"}]
    }
  }
}
```